While rotating the key that encrypts stored credentials, a self-hosted Claude Managed Agents server on the `postgres` backend can keep decrypting with keys it used earlier. The operator supplies those earlier keys in the environment variable `CMA_STORE__CREDENTIALS_ENCRYPTION_KEYS_RETIRING`, which corresponds to `store.credentials_encryption_keys_retiring` and is not accepted in the settings file. The encrypting key, `store.credentials_encryption_key`, must be present for the retiring keys setting to be used.